**Can't find `client.sessions` in the Python SDK. Where do Claude Managed Agents sessions live, and which clouds offer them?**

They sit under the beta namespace, at `client.beta.sessions`, because Claude Managed Agents is a beta feature. Its beta header is `managed-agents-2026-04-01`. Creating a session, an instance of an agent within an environment, looks like this in Python:

```python
session = client.beta.sessions.create(
    agent=agent.id,
    environment_id=environment.id,
)
```

The beta is available on four platforms:

- Claude API
- Claude Platform on AWS
- Claude Models on Google Cloud (Anthropic managed)
- Amazon Bedrock

Amazon Bedrock comes with a warning: most of the standard session samples need changes there, and some parts don't apply. Read the Claude Managed Agents for Amazon Bedrock guide before reusing code such as the call above on that platform.